**Claude Fable 5.1, Mythos 5.1, Fable 5, and Mythos 5 as source models**

These four models share the same readers among Claude models with preserved thinking. Their thinking blocks are usable by Claude Fable 5.2, Claude Mythos 5.2, Claude Fable 5.1, and Claude Mythos 5.1. They aren't usable by Claude Opus 5.6, Opus 5.5, Sonnet 5.6, Sonnet 5.5, or Haiku 5.5. On one of those five, the API drops the blocks for that request, doesn't bill them, and returns no error.